Amazon Bedrock (bedrock-runtime) lists four Claude models for extended thinking through the Messages API, while the variant named simply Amazon Bedrock lists one. Extended thinking is the legacy setting that gives Claude a reasoning token budget with `budget_tokens`.

| Variant | Available | Deprecated |
| --- | --- | --- |
| Amazon Bedrock | Claude Haiku 4.5 | None listed |
| Amazon Bedrock (bedrock-runtime) | Claude Opus 4.5, Claude Haiku 4.5 | Claude Opus 4.6, Claude Sonnet 4.6 |